# Worked Example: Scoping a Zoom Phone Call Queue Dashboard

A developer plans a read-only dashboard with three panels and checks each against the Classic OAuth Scopes reference in the Zoom plugin from Anthropic's knowledge-work-plugins repository. That reference maps OAuth scopes, the named permissions of a Zoom app, to their APIs. The candidates are `phone:read` and `phone:read:admin`.

**Panel one: a user's recordings and voicemails.** The scope `phone:read` lists Get user's recordings, Download a phone recording and Download a phone recording transcript. It also lists Get user's voicemails, Get voicemail details, Get user voicemail details from a call log and Download a phone voicemail. This panel fits the narrower scope.

**Panel two: how calls are routed.** The reference places call-routing objects under `phone:read:admin`. Call queues can be listed, with their details, members and recordings. Auto receptionists can be listed, with their details, policy and IVR. The same scope reads shared line groups, shared line appearances, call pickup groups, monitoring groups, call handling settings and directory backup routing rules.

**Panel three: quality and cost.** List call queue analytics, List past call metrics and Get call QoS belong to `phone:read:admin`. So do Get call charges usage report, Get SMS/MMS charges usage report, Get fax charges usage report, Get operation logs report and List an account's inbound blocked statistics.

**Result.** Panels two and three point to `phone:read:admin`. Panel one is covered there too, because all 30 APIs that the reference lists under `phone:read` are repeated under `phone:read:admin`, alongside the many account-level reads that it adds.